# Decision guide: `/ship` left newer work off an open pull request

You ran the Claude Code command `/ship` on a branch whose pull request is already open, and your latest work didn't reach it. With `/ship`, Claude reviews your change and then keeps working on the pull request from your session, and that follow-up is called a watch. Your next step depends on the message.

## The message is `/ship didn't commit your uncommitted work`

Possible causes include a public repository, auto-merge turned on, and a merge or cherry-pick in progress.

- **Does the message give a `git push` line?** Commit the work yourself, then run that line.
- **Is there no such line?** Run `/ship` again when the message says to.

Check what the review saw as well. If no watch can start, the review covers your uncommitted work. Otherwise a review doesn't cover it, and any unpushed commits that you have can go up with Claude's next push.

## The message is `Nothing pushed` or `Nothing committed or pushed`, with a sentence about unpushed commits

This case applies in a terminal. `/ship` didn't push those commits, for example because a file in them has a name such as `password.txt`. No watch starts, and a watch that was running on that pull request in this session ends.

- **Should the commits go up as they are?** Run the `git push` line in the message.
- **Should the file stay off the pull request?** Take it out of every unpushed commit.

After either choice, run `/ship` again.